A podcast-summary service built on Claude tried a shorter prompt, and the run came in slightly under the old cost. One teammate's spreadsheet, which adjusts for cached input, shows a different saving than another's flat calculation. Nobody is sure the edit helped.

The cost-margin gate, one of three adoption gates in an eval-driven Claude cost search, answers this. A candidate must be strictly cheaper than the incumbent (the current configuration) beyond a margin registered in advance, measured at the stated pricing basis. The pricing basis says which price sheet applies, whether costs are cache-adjusted, and whether rates are promo or standard. One run's reported cost can diverge severalfold across bases.

The team should lock one basis and register the margin before round 1. A saving smaller than the margin fails the gate. The quality-band and mechanism gates must also pass.